To run Anthropic's SDK for the Claude API inside a browser, a developer had to turn the capability on. Support for this arrived on August 22, 2024, and enabling it took one setting, supplied when instantiating the SDK. The setting, with the value that enabled browser usage, was this one:

```
dangerouslyAllowBrowser: true
```